An astronomy club's question bot on Claude Opus 4.8 (`claude-opus-4-8`) contains a hand-written classifier. It looks for words like "calculate" or "orbit" to guess which questions deserve careful reasoning, and it often guesses wrong.

Adaptive thinking in the Claude API makes that decision unnecessary in application code. Thinking can help Claude with very hard tasks, and with `thinking: {"type": "adaptive"}` Claude determines both when to think and how much. On Claude Opus 4.8, thinking is off until the request sets that parameter, so the bot sends it every time:

```json
{
  "model": "claude-opus-4-8",
  "max_tokens": 16000,
  "thinking": {"type": "adaptive"},
  "messages": [{"role": "user", "content": "Which planet has the Great Red Spot?"}]
}
```

Claude can skip thinking for a request that doesn't need it, and the response then contains no `thinking` content block. The bot's parser therefore picks blocks by their `type` and handles a response made of `text` alone.